Good support staff resolve a case, note it briefly and move on. Yusuf, who leads a support team, wants his Claude agent to work the same way and not drag every article it has read into the next batch.

A low compaction threshold produces that rhythm. Context compaction swaps the conversation history for a summary when token usage passes a set count. A Claude Cookbook tutorial from November 24, 2025 gave its ticket agent a 5,000-token threshold, far below the 100,000 default, so that compaction triggers automatically after several tickets. Completion summaries such as tickets resolved, categories and outcomes are kept. Detailed tool results such as full knowledge base articles and drafted responses are dropped, and the next batch starts fresh.

Yusuf's developer passes `compaction_control={"enabled": True, "context_token_threshold": 5000}` to `client.beta.messages.tool_runner` in the Anthropic Python SDK (0.74.1 or later). For Opus 4.6, server-side compaction is recommended.